**No plugin install prompt in `claude -p`, subagents or hooks**

A maintainer who tests a CLI's plugin recommendation through `claude -p` will see no install prompt, and the same is true when a subagent runs the CLI or when the line comes from a hook command's output. Claude Code still removes the line in those cases. Only an interactive terminal session can display the prompt triggered by the `<claude-code-hint />` tag, the stderr line that names an official-marketplace plugin.